**`maxRetries`, `MaxRetries`, `max_retries`: constructor options in four Claude SDKs**

`maxRetries` and its spelling variants set the retry count when a Claude API client is constructed. An async tools loop, which keeps slow tool calls running between Messages API requests, uses 10 so that a short API overload does not end the loop mid-call. TypeScript, C#, PHP and Ruby accept the number at construction, and PHP nests it under `requestOptions`.

```typescript
new Anthropic({ maxRetries: 10 })
```

```csharp
AnthropicClient client = new() { MaxRetries = 10 };
```

```php
new Client(requestOptions: ['maxRetries' => 10])
```

```ruby
Anthropic::Client.new(max_retries: 10)
```